# One API key setup, three kinds of terminal

A team with zsh, bash and Windows users can give the `ant` CLI (Claude Platform's command-line tool) an API key in place of a browser sign-in. Each person gets a key from the Claude Console at https://platform.claude.com/keys/api-keys and stores it in `ANTHROPIC_API_KEY`, the variable that the CLI reads.

**zsh**

```bash
echo 'export ANTHROPIC_API_KEY=sk-ant-api03-...' >> ~/.zshrc
source ~/.zshrc
```

**bash**

```bash
echo 'export ANTHROPIC_API_KEY=sk-ant-api03-...' >> ~/.bashrc
source ~/.bashrc
```

**Windows**

```powershell
setx ANTHROPIC_API_KEY "sk-ant-api03-..."
```

The three differ in when the key becomes usable. In zsh and bash, the `source` line loads the edited file into the shell that you're typing in. After `setx`, the current window doesn't have the key, so open a new terminal before running `ant`.

## Name a workspace if the key needs one

A personal key or service account key that is scoped to the organization doesn't settle which workspace a command runs in. Supply a `wrkspc_...` ID, either in `ANTHROPIC_WORKSPACE_ID`, which the CLI picks up on its own, or with the `--workspace-id` flag. This first message to `claude-opus-5-6` uses the flag:

```bash
ant messages create \
  --workspace-id wrkspc_01... \
  --model claude-opus-5-6 \
  --max-tokens 1024 \
  --message '{role: user, content: "Hello, Claude"}'
```

## Try a different key once

There's no need to edit a startup file or rerun `setx` to test a second key. Add `--api-key-stdin` to the command and pipe the key into it. The override lasts for that single run, and the stored key applies again on the next.